Where should an application built on the legacy Claude Sonnet 5.5 go next? The suggested destination has knowledge that is reliable through October 2026 rather than June 2026, and its effort parameter defaults to `medium` where Claude Sonnet 5.5 defaults to `high`. Base rates stay at $2 per million input tokens and $10 per million output tokens, with the same 128K output limit and 1M context. That destination is Claude Sonnet 5.6, the current Sonnet model.